**Decision Guide: Which Metric Answers Your Stakeholder's Question About Claude Ticket Routing?**

Managers ask different things of a support ticket routing system built on Claude. Each question below maps to a metric that can be useful regardless of whether an LLM handles the routing.

**"How long do tickets wait for an owner?"** Report time-to-assignment, the speed of assignment after submission. Averages under 5 minutes are often seen in best-in-class systems, and near-instantaneous routing is possible with LLM implementations. Faster assignment generally leads to quicker resolutions.

**"How long until the problem is solved?"** That is a different clock. Average handling time covers a ticket from start to finish. Industry and complexity change the benchmark widely, but under 24 hours for non-critical issues is a goal for many organizations.

**"Is one conversation enough?"** Use first-contact resolution rate, the share of tickets resolved in the first customer interaction. Typical benchmarks are 70 to 75 percent, and top performers reach 80 percent or higher.

**"How much work moves up a tier?"** The escalation rate shows how often tickets go to higher support tiers. Strive for under 20 percent; best-in-class systems achieve 10 percent or less.

**"Are customers happy?"** Customer satisfaction (CSAT) scores, often gathered through post-interaction surveys, answer this. The aim is 90 percent or higher, with top performers often at 95 percent or above.

**"Are agents getting more done?"** Agent productivity is tracked as tickets resolved per agent per day or hour. A 10–20 percent gain after implementing the new routing system is the aim.

**"Is support getting cheaper?"** Cost per ticket is the average cost of resolving each one. Although benchmarks vary widely, many organizations aim to cut it by 10–15 percent after improving routing.